**Listing licensed and unassigned Zoom Rooms**

Whether an app wants the Zoom Rooms that are under a Zoom Phone license or the ones that have no Zoom Phone assignment, the OAuth scope does not change. The Zoom plugin's `granular-scopes.md` reference gives one pair of granular scopes for both "List Zoom Rooms without Zoom Phone assignment" and "List Zoom Rooms under Zoom Phone license", and either suffixed form is listed:

```
phone:read:list_rooms:admin
phone:read:list_rooms:master
```